`eager_input_streaming` is an optional setting on a custom tool in the Claude beta Messages API with three states. Set to `true`, tool input parameters stream incrementally as they are generated, and types are inferred on the fly rather than buffering the full JSON output. Set to `false`, streaming is disabled for that tool even if the fine-grained-tool-streaming beta is active. Null, the default, uses the default behavior based on beta headers.

```json
{
  "name": "write_report",
  "input_schema": {"type": "object"},
  "eager_input_streaming": true
}
```